**Q: Beginner question. Where do I pick which Claude model my agent uses in the Claude Agent SDK?**

Set the `model` option. In the Agent SDK, for both Python and TypeScript, `model` chooses which model runs the session.

It is separate from the options that shape how the agent loop behaves. The `effort` option controls how much reasoning Claude applies, and the permission mode (`permission_mode` in Python, `permissionMode` in TypeScript) controls whether the agent asks for approval before using tools. Your choice of `model` does affect `effort`, though: not all models support the effort parameter, and the `"xhigh"` level works only on the models that support it.